Two agents for a bird-watching app behave differently on a fresh self-hosted Claude Managed Agents server. The sightings agent can't be saved at all. The species-facts agent saves fine but never consults the web. One cause can explain both: features that stay off after installation until a server setting turns them on.

An agent that names an MCP server can't be saved until MCP servers are set up. Likewise, an agent that names a web tool and leaves that tool on can't be saved until web tools are set up. The quiet case is an agent with the default toolset, which runs without web tools and produces no error. The developer should set up whichever of the two features the app uses and create the agents afterward. Web tools depend on the inference provider as well.